# Self-check: content changes and idle time in Claude Code prompt caching

Claude Code's prompt cache helps only when the start of a request (its prefix) matches recently processed content and that content has not expired. Test both halves with these exercises.

**1. Name the actions that keep the cache, and state what they share.**
*Answer:* Editing repository files, editing CLAUDE.md mid-session, toggling between Manual and accept edits, changing output style, invoking skills and commands, running `/recap`, rewinding, and spawning a subagent. Each either adds to the end of the conversation or does not touch the request. A skill or command whose `model` value applies is an exception, since it can be a model switch for that turn.

**2. You edit a rule with `paths:` frontmatter, then edit a subdirectory's CLAUDE.md. The rule has not loaded yet; the nested CLAUDE.md has. Which edit counts?**
*Answer:* The rule edit. Both kinds of file load on demand, and an edit made before loading takes effect. The nested CLAUDE.md is already part of the conversation history, which a mid-session edit does not retroactively change.

**3. What time to live (TTL) values does the API offer for cached prefixes?**
*Answer:* Five minutes and one hour. The TTL is the length of gap the cache survives. The one-hour option lasts through longer breaks and charges a higher rate for cache writes.

**4. Developer A works in a four-minute burst and quits. Developer B leaves a session idle for 30 minutes and returns. Who benefits from the one-hour TTL?**
*Answer:* Developer B, who skips the reprocessing that an expired prefix would require. Developer A never idles past five minutes, so the hour means a higher write rate for lifetime that goes unused.